**`updatedInput` from hook callbacks**

`updatedInput` is the input value that a PreToolUse or PermissionRequest hook callback can return in the TypeScript Claude Agent SDK. Version 0.3.300 began validating it in the same way as Claude's own input, and any unknown keys in it were dropped. The new validation covered those two kinds of hook callback. `canUseTool` was left unchanged by the release.